**How to Draft Eligibility Criteria with the clinical-trial-protocol Skill's Template**

These steps follow the guidelines for Sections 5.1 (Inclusion Criteria) and 5.2 (Exclusion Criteria) in the NIH/FDA protocol template shipped with the clinical-trial-protocol skill in Anthropic's anthropics/healthcare repository. Eligibility criteria are the rules that decide who may enter a trial.

1. **Define who qualifies.** Write criteria that spell out the participant characteristics required for study entry or enrollment. Name the specific laboratory tests or clinical characteristics that will be used to enroll or exclude people.
2. **Account for risk.** Consider the risks of the study intervention while writing both lists, so that those risks are minimized.
3. **Handle screening.** Where participants require screening, separate those being screened from those being enrolled, and determine whether screening procedures will be carried out under a separate screening consent form.
4. **Remove mirrored criteria.** A single criterion should not appear on both lists. The template's example of what to avoid is age >18 years old as an inclusion criterion paired with age ≤18 years old as an exclusion criterion.
5. **Be specific about contraception.** When reproductive status, such as pregnancy, lactation or reproductive potential, affects eligibility, give specific contraception requirements, for instance licensed hormonal or barrier methods.
6. **Order criteria for multiple populations.** A trial with more than one study population should set out the shared inclusion and exclusion criteria first, and then the specific criteria for each subpopulation.

The skill's README warns that the protocols it generates are preliminary. They do not constitute an official FDA or IRB determination or approval.